During a trial of her company's internal assistant, IT administrator Noor watches a colleague approve a link such as `bank.com.login.example.net` after reading only its first words. She asks the developers what the consent screen could do better.

The assistant is a Model Context Protocol (MCP) client, and the link arrived through URL mode elicitation, where a server asks the user to open an external address. MCP version 2026-07-28 says clients implementing this mode MUST handle URLs carefully to keep users from unknowingly clicking malicious links, and two recommendations address Noor's case.

Clients SHOULD highlight the domain of the URL, which mitigates subdomain spoofing like the address her colleague misread. Clients SHOULD also warn about ambiguous or suspicious URIs, such as those containing Punycode. The developers add both on top of the required steps of showing the full URL and obtaining explicit consent.